**Q: In a Python Agent SDK `Stop` hook, does `stop_hook_active` just mean that my stop hook is registered? If so, it seems pointless.**

It means something else. In `claude-agent-sdk`, the `Stop` event is called when execution is stopping, and its input type is `StopHookInput`. The `stop_hook_active` field on that type is a `bool` that is `True` when Claude is already continuing because of a stop hook. It describes the state of the run, so your callback can tell whether a stop hook is the reason Claude kept going before this event.

The field is required, so every `StopHookInput` includes it and direct indexing is safe:

```python
def already_continuing(hook_input):
    return hook_input["stop_hook_active"]
```